Claude Opus 5.6, Claude Sonnet 5.6 and Claude Opus 5.5 always have thinking on. With the Claude Java SDK, a request may leave out `.thinking(...)` or send `ThinkingConfigAdaptive`, the config under which Claude decides how much to think, and the two are equivalent. `ThinkingConfigDisabled` produces a 400 whatever effort level is set. A thinking budget is refused with a 400 as well.

```java
MessageCreateParams params = MessageCreateParams.builder()
    .model("claude-opus-5-6")
    .maxTokens(16000L)
    .addUserMessage("What is 27 * 453?")  // no .thinking(...): same as adaptive
    .build();
```